**Question:** Can I use Agent Skills with Claude but leave code execution switched off? I'd prefer to enable as few tools as possible.

**Answer:** The launch terms ruled that out. When Agent Skills launched in beta on October 16, 2025, under the beta identifier `skills-2025-10-02`, they required the code execution tool to be enabled. A Skill is an organized folder of instructions, scripts, and resources that Claude loads dynamically to perform a specialized task, and Anthropic introduced Skills as a new way to extend Claude's capabilities. Plan to enable the two features together. One related change came later: on February 17, 2026, the code execution tool stopped requiring a beta header of its own.